**Q: I'm browsing the Zoom plugin for Claude and found a macOS file under the Video SDK skills. What is it meant to help with?**

That file, `skills/video-sdk/macos/macos.md`, is the macOS Video SDK overview, a platform skill in the partner-built Zoom plugin in the `anthropics/knowledge-work-plugins` GitHub repository. The plugin as a whole helps plan, build and debug Zoom integrations. This particular skill names three purposes: building custom macOS desktop video experiences, managing richer desktop scenarios for devices, windowing and rendering, and integrating session controls with native app architectures. It also links to Zoom's macOS documentation at https://developers.zoom.us/docs/video-sdk/macos/ and to the API reference at https://marketplacefront.zoom.us/sdk/custom/macos/annotated.html.